Months ago, a hobbyist woodworker posted a link to a Claude chat about a workbench design on a forum. He has since found that his measurements were off, and he wants the link to stop working before someone builds from it. Editing the forum post isn't enough, because others have copied the link.

Unsharing the chat in Claude solves this. He opens the chat's "Share" menu, clicks the visibility dropdown, and changes the setting from "Public" to "Private". That change disables the direct link. If he corrects the measurements in the same chat and later shares it again, the snapshot, which is the shared view of the conversation, is updated to include the new messages.